**Q: I work in a big codebase and want Claude Code to hold as much of it as possible. Which models have the largest window there?**

In Claude Code on paid Claude plans (Pro, Max, Ultra, Team, Enterprise), ten models have a 1M token context window with no special condition attached:

- **Fable:** Claude Fable 5.2, Claude Fable 5.1, Claude Fable 5
- **Opus:** Claude Opus 5.5, Claude Opus 5, Claude Opus 4.8, Claude Opus 4.7
- **Sonnet:** Claude Sonnet 5.5, Claude Sonnet 5
- **Haiku:** Claude Haiku 5.5

Claude Opus 4.6 and Claude Sonnet 4.6 can also reach 1M tokens in Claude Code, but you have to select `claude-opus-4-6[1m]` or `claude-sonnet-4-6[1m]` with `/model`. Opus 4.6 needs usage credits enabled on Pro, and Sonnet 4.6 needs them on every plan except usage-based Enterprise plans.